Freelancer Aiko keeps a dozen client repositories in her home folder and runs various command-line tools outside Claude Code. She wants Claude Code's suggested list of trusted infrastructure for auto mode, where a classifier judges tool calls, to draw on more than the one project she has open.

When she runs `/auto-mode-setup`, Claude Code asks how she uses this project and offers two optional scans before it scans anything. Each adds one source:

* The first word of each command in her shell history
* The remote hosts and names of the repositories under her home directory

She can decline them. The scan still reads the project's `CLAUDE.md`, `README.md`, config files, and git remotes, her `autoMode` and `permissions.allow` settings, and details from commands Claude ran in recent sessions there. Her Max plan needs v2.1.228 or later (v2.1.233 on native Windows).